`FileImageSource`, `UrlImageSource` and `Base64ImageSource` are the three types that can fill `Source` on an `ImageBlockParam` in the Claude API C# SDK. `FileImageSource` refers to an image by its Files API id. `UrlImageSource` has a `Url` property. `Base64ImageSource` has `Data` for the base64-encoded image and `MediaType` for its format, such as `MediaType.ImagePng`.

```csharp
new ImageBlockParam { Source = new Base64ImageSource { Data = imageData, MediaType = MediaType.ImagePng } },
new ImageBlockParam { Source = new UrlImageSource { Url = "https://example.com/chart.jpg" } },
```